**Incident review: debugging requests that returned no answer**

This practice scenario follows a code-help service that sends bug reports to Claude Opus 5.6 (`claude-opus-5-6`) over the Messages API with `thinking={"type": "adaptive"}`.

**What users saw.** Easy questions were answered normally. For the hardest bug reports, the reply stopped partway or contained no answer text.

**Cause.** Thinking, the reasoning Claude does ahead of its answer, counts toward `max_tokens`. Adaptive thinking runs longer on a tricky bug, and the service's limit was small enough that the reasoning used all of it before the answer could begin.

**Options weighed.**

1. *Raise the limit.* A higher `max_tokens` leaves room for both reasoning and answer. Each SDK spells the field its own way: `maxTokens` in PHP, `.maxTokens()` in Java, and `MaxTokens` in C# and Go.
2. *Lower effort.* Effort decides how readily and how deeply Claude thinks, so a lower setting also addresses the cut-off. It suits routine traffic that costs too much or takes too long. Shallow answers point the other way, to higher effort, and this service depends on thorough answers to hard bugs.
3. *Use Resumable Messages.* This feature lets Claude pick up the same reasoning in another request. It is in beta.
4. *Steer from the prompt.* When only one turn is unusually hard or unusually routine, the prompt for that turn can steer how much Claude thinks.

**Decision.** The team raised `max_tokens` and kept effort where it was. It noted prompt steering for individual routine turns and scheduled a trial of the Resumable Messages beta for the longest debugging jobs.